Potential bugs or issues, security concerns, performance considerations, documentation and comments, and code quality and best practices are the five things examined when a pull request goes through the `review-pr` command of the anthropics/claude-cookbooks repository. The command has Claude delegate this analysis to another agent, handing over the pull request's diff together with the files it changes. The delegation runs through the Task tool, and the agent is selected with `subagent_type: "code-reviewer"`.